**Skill sharing toggle in Claude**

The Skill sharing toggle is an organization-level setting in Claude that concerns whether members can share skills, the packages of specialized knowledge and workflows that extend what Claude can do, with colleagues. It is on by default for Team plans. It is also on by default for Enterprise plans that haven't set a skills preference. Organizations with HIPAA readiness or other regulated configurations are the exception, since skill sharing is off by default for them.